**We have an internal agent plus one that executes code uploaded by the public. Is a second self-hosted environment in the same workspace enough separation?**

Go one step further. For untrusted code on Claude Managed Agents self-hosted sandboxes, each trust boundary gets its own workspace and its own environment. Your internal agent is one boundary and the public uploads are another, so you need two workspaces, each with its own environment. Create one per side in Python, using a client for that workspace:

```python
import anthropic

client = anthropic.Anthropic()

environment = client.beta.environments.create(
    name="public-uploads", config={"type": "self_hosted"}
)
```

An environment key covers one environment's work queue, so each side also gets its own key. Container hardening and egress limits remain your job on both.